A seller named Rafael finishes a discovery call and wants a record of what came out of it. He took only a few notes and wonders whether the call's transcript can serve as the basis.

The Common Room plugin, a partner-built plugin in the anthropics/knowledge-work-plugins repository, handles this in its call-prep skill. That skill uses the optional `~~conversation intelligence` connector, a placeholder for whichever conversation intelligence tool the user connects, to log what came out of a call from its transcript and analysis. Zoom (via MCP) is the included server for the category, and Gong is another option.

What Rafael experiences depends on his setup. With such a tool connected, call-prep logs the outcome from the transcript and analysis. If none is connected, the skill asks the seller for notes instead, so Rafael would supply the notes that he took.